# Troubleshooting: cloud calls succeed although blocks are on

**Applies to:** the self-hosted Agent Proxy for Claude Code, with a secrets file entry that uses `identity: aws_credentials` or `identity: gcp_access_token`.

**Symptom.** You set `SELF_HOSTED_AGENT_PROXY_BLOCK_DANGEROUS_CLOUD_CALLS`, the variable that adds best-effort blocks on risky cloud calls, and a session's Lambda, ECS, or Compute Engine call still went through.

**First check.** Look in the proxy's log for an `agent_proxy_dangerous_cloud_calls_blocked` line with the value you set. A missing line means the blocks are off, and the proxy needs an update. If the line is there, the call probably falls under one of two known gaps.

**Cause A: the list omits `read-only`.** A value such as `secrets,credentials,compute,storage` leaves some calls that manage VMs or deploy or run code unblocked. Lambda calls and most ECS calls are examples.

**Cause B: the call is a Compute Engine read.** Most Compute Engine `GET` reads pass even when the value is `all`, which enables every type.

**Why it matters.** Calls through these entries run as the proxy's own cloud identity. Sessions could use that identity to read the proxy's cloud secrets or to get cloud credentials that are usable outside the proxy.

**Fix.** Treat the identity's AWS permissions or Google Cloud roles as the limit. Remove any right to manage VMs, deploy code, or run code in an AWS account or Google Cloud project that contains any of these:

- the proxy
- the proxy's identity
- the proxy's secrets
- a runner of the self-hosted setup
- the orchestrator

If sessions don't need the service, remove its host from the entry's `allowed_hosts`, the list of hosts that the entry can be used with.